A developer at a commercial real estate firm needs an agent to go through four hundred lease agreements, pull out the renewal terms, and then compare them across buildings. Her first plan is a home-made script that splits the pile into batches, launches agents and stitches the stages together.

Dynamic workflows in Claude Managed Agents fit this job. They let an agent run many agents in phases as a background workflow run, which suits large jobs involving hundreds of documents or many sources. The lease task has that shape: a lot of material, and stages such as extraction followed by comparison.

She turns the feature on in the agent's configuration:

```
multiagent: {type: "multiagent_20261001", workflows: {type: "enabled"}}
```

She also adds a line to the system prompt saying when to start a run. The agent writes the workflow itself.